Newly hired at a travel-booking firm, Hana inherited an integration with the Claude API and a spreadsheet of limits that a former engineer had typed in months earlier. To check whether the numbers still held, she considered ramping up test traffic until requests started failing.

There is a direct way to find out. The Claude Console shows an organization's current usage tier and its limits. A usage tier is the level that defines an organization's spend limits and rate limits, with rate limits currently measured in requests per minute, input tokens per minute and output tokens per minute.

An old spreadsheet can go stale, because organizations advance tiers automatically on reaching usage thresholds, up to Tier 4, and each tier has different limits. Hana should view the current tier and limits in the Claude Console and update her capacity plan from what appears there.